Domain for Anything by WeInc is a Claude plugin that points a user's domain at an https page, and WeInc describes it as "safe by design". WeInc gives two grounds for that description. First, the plugin refuses shortened links, downloads, non-https addresses and fake sign-in pages. Second, nothing is bought in the chat.